**Q: We run Claude Desktop as Code-only, with chats and tasks off. I heard Unified Claude is on by default now. Is there a deadline to opt out before it shows up for everyone?**

There is no deadline, and you don't need to do anything. Unified Claude, which combines chats and longer tasks into one experience, is on by default in current versions of Claude Desktop. However, if you haven't saved the **Unified Claude** switch in the Enterprise Admin Console for Claude Desktop 3P, your earlier settings decide what members get. When only Code was on, with chats and tasks turned off, members keep only Code. The console keeps Unified Claude off for them, with no end date.